**Before adding a text editor tool next to desktop control**

A Python loop written for computer use alone can safely pass over every block that isn't a desktop action. Declare the text editor tool or a custom tool in the same `tools` array on the Claude API, and that shortcut discards their calls. The place to add routing for them is where your code decides whether a block in `response.content` belongs to `computer_toolset_20260801`:

```python
is_computer_call = block.type == "tool_use" and block.toolset_name == "computer"
```

Any `tool_use` block that fails this test belongs to another tool, and the distinguishing field is `toolset_name`.